**One step both MCP tunnel OAuth methods share**

Whichever way you tell Claude Enterprise where the OAuth endpoints are, whether Tunnel OAuth configuration or split metadata, the MCP tunnel first needs a route to the authorization server. You don't create a connector for that route. To work out the address Claude uses, open the tunnel's page in claude.ai, copy the tunnel domain, and put the route name in front of it, leaving out any port. Naming the route `auth` on the domain `abc123.tunnel.anthropic.com` yields `https://auth.abc123.tunnel.anthropic.com`, which is the route's tunnel hostname.